Drafting a fellowship proposal, a synthetic biologist struggles to explain why she built her project around one commitment and not another. The strategy page of the Parameter Fixation Strategy skill, in Anthropic's bio-research plugin, has her answer four strategic questions. Quick prototype covers how to test quickly. Team strengths covers who is good at what. Passion covers what energizes her, and competitive advantage covers her edge. These match the questions the skill uses to identify which parameter, or defining project choice, to fix.

The page then adds a historical parallel, an example like Illumina where constraints drove innovation in her field. She fills in three lines: the constraint (what seemed limiting), the innovation (how people worked within it), and the application (how this applies to her own project).